**Q: Status numbers in Zoom Client View events: what do they mean for the connection and for breakout rooms?**

A: Two events in Client View, the full-page integration of the Zoom Meeting SDK for Web, report numeric statuses, and their scales differ. As given in the Zoom plugin's zoom-meeting-sdk-web skill, `onMeetingStatus` reports `data.status` as 1 for connecting, 2 for connected, 3 for disconnected or 4 for reconnecting. `onRoomStatusChange` reports breakout room status as 2 for InProgress, 3 for Closing or 4 for Closed. A 4 therefore means reconnecting in the first event and Closed in the second.

```javascript
ZoomMtg.inMeetingServiceListener('onMeetingStatus', (data) => {
  console.log('Meeting status:', data.status);
});

ZoomMtg.inMeetingServiceListener('onRoomStatusChange', (data) => {
  console.log('Breakout room status:', data);
});
```